**Check shared jobs before offboarding a user**

Before removing someone from an organization on Claude Platform, find out whether a nightly job or shared tool authenticates with a key that belongs to that person's own account. If it does, the job loses access when the removal goes through, because that kind of key stops working as soon as its user is out of the organization. The key type with this behavior is the personal key, and the behavior matters for offboarding automated with the Admin API.